An identifier such as `claude-sonnet-5-5`, which names Claude Sonnet 5.5 on the Claude API, can leave a developer with questions about the naming scheme behind it. How do IDs of this kind work, and what do aliases and pinned snapshots do? Claude Platform explains all three under the heading "Model IDs and versioning", available at https://platform.claude.com/docs/en/about-claude/models/model-ids-and-versions.